# Case study: sorting four workloads for Claude fast mode

A publisher reviewed four Claude workloads to see which could use fast mode, the premium-priced option for higher output tokens per second.

**Overnight tagging** goes through the Batch API. Fast mode isn't available there, so it was removed from the list.

**Reader support** runs under a Priority Tier commitment, which fast mode doesn't work with either.

**Manuscript review** sends 300,000 input tokens to Claude Opus 5.5 and gets 5,000 back. Fast mode's price is a multiplier on standard rates that holds over the whole context window, including requests beyond 200k input tokens. At $8 USD per million input tokens (MTok) and $40 USD per output MTok, the call costs $2.40 + $0.20 = $2.60, before prompt caching multipliers and the data residency multiplier, which apply on top.

**The editing assistant** reuses a long style guide through prompt caching. It qualifies, with a caveat: requests at different speeds don't share cached prefixes, so dropping from fast to standard speed causes a cache miss.

For the two workloads that remained, the team compared models in USD per MTok:

| Price level | Input | Output | Models |
| --- | --- | --- | --- |
| Lowest | $8 | $40 | Claude Opus 5.6, Claude Opus 5.5 |
| Middle | $10 | $50 | Claude Opus 5 |
| Highest | $16 | $80 | Claude Fable 5.2, Claude Mythos 5.2 |

Fast mode for Claude Opus 5 is in research preview, and Claude Opus 5.6 offers it on Claude Models on Google Cloud (Anthropic managed and Google managed). On the Google managed platform, Google Cloud sets the fast mode prices.